**Opening a flagged exchange, and whether it leaves a log entry**

*How does someone pull up the text of a flagged message on Claude Models on Google Cloud (Anthropic managed)? I'm guessing Google logs that automatically.*

The Safety Cases API route is `GET /v1/compliance/review/items/{id}`, and it needs `complianceReviewItems.get`. That permission authorizes reading the prompts and responses of flagged messages, and it applies to every workspace in your organization. `roles/claude.admin` is the sole predefined role that has it.

Your guess about logging is wrong under default settings. Google Cloud records this read route in Data Access logs, and those are off by default. To audit these reads, turn Data Access logs on.